**One custom tool, three calls: following a test runner through a Managed Agents session (Java)**

Consider a Managed Agents agent that has a custom tool for running a project's tests. A custom tool executes in your Java process, and the session announces each call with an `agent.custom_tool_use` event. The handler begins every time by reading the event's `evaluated_permission`, and that value determines what follows.

*Call A arrives with `deny`.* The handler stops there. The tests are not started, and the handler sends no answer for this call, not even a result that reports a refusal.

*Call B arrives with `ask`.* The call has paused for a decision. It must be confirmed before the tests run, so starting them early while waiting is wrong.

*Call B, once confirmed.* The handler runs the tests and reports the output. Two classes from `com.anthropic.models.beta.sessions.events` are involved:

```java
import com.anthropic.models.beta.sessions.events.BetaManagedAgentsUserCustomToolResultEventParams;
import com.anthropic.models.beta.sessions.events.EventSendParams;

var result = BetaManagedAgentsUserCustomToolResultEventParams.builder()
    .customToolUseId("sevt_abc123")
    .addTextContent("All 42 tests passed.")
    .build();

var params = EventSendParams.builder()
    .addEvent(result)
    .build();

client.beta().sessions().events().send(session.id(), params);
```

`BetaManagedAgentsUserCustomToolResultEventParams` holds the result itself. Its `customToolUseId` is the id of the `agent.custom_tool_use` event for call B, and `addTextContent` supplies the text. `EventSendParams` carries the event, and `send` delivers it to the session identified by `session.id()`. The call sits under the SDK's `client.beta()` namespace.

*Call C arrives with neither `ask` nor `deny`.* No confirmation step applies, so the handler runs the tests and sends a result with the same code, using call C's own event id.